**Practice exercises: file handling in self-hosted Claude Managed Agents**

**1.** On Docker Compose, where each session has a volume holding its `/workspace` files, three sessions are closed at noon. Session A is archived, session B is deleted, and session C, which a failure ended that morning, is archived. When does each volume go away?

*Answer.* A's volume is removed within about 1 hour and B's within about 2 hours. C's stays until 7 days after its last turn, because archiving does not change the timing for a session ended by a failure.

**2.** An agent has changed a memory store and its sandbox has not saved the change yet. You want the session gone. What order of operations protects the change?

*Answer.* Archive, then delete. Archiving gives the sandbox time to save, while an immediate delete loses whatever was unsaved.

**3.** A colleague notices volumes on the Docker host whose sandboxes are not running and proposes `docker volume prune --all`. Do you agree?

*Answer.* No. That command must never be run on the host. A sandbox stops when its session is idle, so those volumes can belong to live sessions between turns, and the command deletes their files.

**4.** You start a worker yourself and want the agent to edit `draft.md`. When does the file go in, and how does the result come out?

*Answer.* Put it in the working directory before sending the message, and read the result from that directory afterward.

**5.** What changes if you start one container for each session?

*Answer.* You stage the session's files in a directory, mount it as the working directory, and collect the files after the container exits.